Build scripts and saved settings sit on the same machine as the browser for a birdwatching sightings collector. Its author reasons that an agent limited to a web browser has no way to open them.

A browser can open local files, though. With the browser toolset in the Claude Python and TypeScript SDKs, which is in beta, a `file:` URL lets Claude read files on the browser host. Egress rules, the network limits on what the container may reach, don't prevent that.

Scheme checking is left to you, because the SDK doesn't do it. The driver, meaning your code that controls the browser, must refuse every scheme you don't intend it to open: `file:`, and also `view-source:`, `data:` and `javascript:`. For most drivers, `http` and `https` are the only schemes needed, so the collector should accept those and turn away the rest.